`zoom-mcp/whiteboard` is the dedicated skill for Whiteboard-specific MCP (Model Context Protocol) work in the partner-built Zoom plugin for Claude, stored at `whiteboard/SKILL.md` under the `zoom-mcp` skill. The parent `zoom-mcp` skill routes Whiteboard-specific requests to it because the Zoom MCP endpoint and the Whiteboard MCP endpoint are separate.